Weeks after a furniture retailer's requests were rerouted, a developer at a product-description service decides to remove the retailer's record. She reasons that the retailer's own storage was disconnected at the reroute, so there should be nothing to wait for.

The reroute disconnected nothing. On Claude Platform, moving traffic off Enterprise Frontier Safeguards (EFS) leaves a customer-held bucket and any key attached to the customer's linked workspace. What detaches the bucket is archiving that workspace, an action that can't be undone. Since a bucket was attached, a 3-hour wait follows the archive, and the API refuses to delete the user profile until that time has passed. Before archiving, she should stop requests carrying the profile ID, wait for open Safety Cases to close, and download or delete files and results, because neither is possible afterward.